`session_id` on an Inference hooks file frame is whatever conversation identifier the app sent, or `null` where there is no session. A file frame is the request about a member's upload that goes to a Claude Enterprise organization's AI security server under file checks, which are in beta. The value doesn't prove the conversation exists, and it doesn't prove the conversation belongs to the member uploading the file. An allow or deny rule shouldn't be based on it.